**Q: How do I detect that the model declined a request, or got cut off, in the Claude Agent SDK?**

Look at `stop_reason` on the result message, which says why the model stopped generating on its final turn. Its type is `string | null` in TypeScript and `str | None` in Python. Common values are `end_turn` (finished normally), `max_tokens` (hit the output token limit), and `refusal` (declined the request).

For refusals, test `stop_reason === "refusal"` in TypeScript or `stop_reason == "refusal"` in Python.

On error results that the loop produced, the field carries the value from the last assistant response before the loop ended. The result that Claude Code synthesizes after a session crash carries `null`.